**I've been tracing LLM apps for years, but I'm new to Office agent spans. Where are token usage and an ID I can hand to support?**

Both are on `agent.stream`, a child of the root `agent.query` span, emitted once per API call to Claude with SpanKind CLIENT. Billed usage is in `input_tokens` and `output_tokens`, and prompt cache activity is in `cache_read_tokens` and `cache_creation_tokens` when the provider's response includes them. For support correlation, use `request_id`, the Anthropic API request-id header. The span also carries `model` (the model ID for that call), `max_tokens`, `agent.message_count` (messages in the conversation at stream start) and `stop_reason`, with values such as `end_turn`, `tool_use` or `max_tokens`.